Finishing up on a shared library computer, Grace logs out of Claude and assumes that also closes the recipe app she entered with her Claude account. It doesn't. With Sign in with Claude (beta), logging out of Claude leaves her logged in to the app, so she must log out in the app itself.

The other ways of ending the relationship are separate too. Disconnecting the app from Claude stops Claude from using it, but doesn't unlink the app or delete her account with it. Unlinking, done under Settings > Account, is what stops the app from checking her Claude details again. Deleting her account with the recipe app depends on that app, so she contacts its team, and doing so doesn't affect her Claude account.